**Our liquid handler log has one row for each aspirate and another for each dispense. I was going to keep both rows in the Allotrope output and label them with a "transfer type" field. Any problem with that?**

Yes. The Field Classification Guide of the instrument-data-to-allotrope skill, in the bio-research plugin, says not to use a "transfer type" field in Allotrope Simple Model (ASM) output. Pair the operations into a single measurement with source and destination fields instead. For liquid handlers, a measurement represents a complete transfer, so you match aspirate and dispense by probe number and write one record per pair:

```json
{
  "measurement identifier": "TRANSFER_001",
  "sample document": {
    "source well location identifier": "1",
    "destination well location identifier": "2",
    "source well plate identifier": "96WP001",
    "destination well plate identifier": "96WP002"
  },
  "aspiration volume": {"value": 26, "unit": "μL"},
  "transfer volume": {"value": 26, "unit": "μL"}
}
```